Marta is a dental hygienist who trades in her spare time, and she keeps her account on Revolut X. Between patients she has little patience for menus, and she wonders whether she could simply ask in ordinary sentences how her holdings and orders stand.

The Claude marketplace lists a plugin for this, named Revolut X and made by Revolut LTD. A plugin here is an add-on that gives Claude a set of tools for a particular service. According to its listing, the Revolut X plugin lets users check balances, view orders, analyze markets and backtest trading strategies on Revolut X, "All through natural language in Claude." Backtesting means trying a strategy against past market data.

To get it, Marta opens the Revolut X page in the Claude marketplace and selects "Add to Claude", which opens in a new tab.